**Must I choose between Anthropic's built-in toolset and my own tools when creating a Claude Managed Agents agent in Python?**

No. A single `tools` list takes the built-in `agent_toolset_20260401` entry and any `"type": "custom"` entries side by side, and `system` gives the agent its role. This reviewer runs on `claude-opus-5-6`:

```python
agent = client.beta.agents.create(
    name="Code Reviewer",
    model="claude-opus-5-6",
    system="You are a senior code reviewer.",
    tools=[
        {
            "type": "agent_toolset_20260401",
            "default_config": {"permission_policy": {"type": "auto"}},
            "configs": [
                {"name": "web_fetch", "enabled": False},
                {"name": "web_search", "enabled": False},
            ],
        },
        {
            "type": "custom",
            "name": "run_tests",
            "description": "Run the test suite",
            "input_schema": {
                "type": "object",
                "properties": {
                    "test_path": {"type": "string", "description": "Path to test file"}
                },
                "required": ["test_path"],
            },
            "permission_policy": {"type": "auto"},
        },
    ],
)
```

Agents are persistent, so make this call once during setup, store the ID, and reuse it for every session instead of creating agents in the request path.